**Q: Does a Managed Agents memory store have to start empty and be filled by the agent? We already have a formatting guide we'd like it to know on day one.**

You can load it yourself first. Seeding is an optional step in Claude Managed Agents: once a memory store (the beta feature for text documents that persist across sessions) exists, you may add reference material before any agent runs. In the Python SDK, create a memory by giving the store's ID, a path and the content:

```python
client.beta.memory_stores.memories.create(
    store.id,
    path="/formatting_standards.md",
    content="All reports use GAAP formatting. Dates are ISO-8601...",
)
```

Here `store` is the object returned by `client.beta.memory_stores.create`, and the path is the address of the new memory within that store.